Long-horizon reasoning means working on a task over an extended session, and current Claude models (Claude 4.6 and later, and Claude Haiku 4.5) handle it with strong state tracking. They stay oriented by advancing steadily on a few items at a time instead of attempting the whole job in one pass. The ability is most visible across several context windows or task iterations, where Claude saves its state and resumes in a fresh window.